**Why does a sandbox start the moment I create a session on self-hosted Claude Managed Agents, before the agent has called any tool?**

That's the default behavior of `scheduler.sandbox_claim` (`CMA_SCHEDULER__SANDBOX_CLAIM`), which decides when a worker can start a session's sandbox. Its default, `immediate`, allows the start as soon as the session is created, so the first tool call waits least.

The alternative is `scheduler.sandbox_claim: tool_call`. With it, a worker can start the sandbox only at the session's first tool call that needs one, and a session that never makes such a call uses no sandbox. The cost is that you give up the shortest wait on that first call. Choose `tool_call` when many sessions never need a sandbox, and keep `immediate` when a fast first tool call matters more.